A wrong figure from a unit-conversion feature on Claude Sonnet 5.6 may trace back to message order. Suppose the user turn asks for just the computed value ("Number only") and operator text comes directly after it as a separate entry. In that arrangement Claude Sonnet 5.6 can skip thinking and answer incorrectly. Putting the operator text inside the user message, ahead of the question, is the fix. The separate entry that triggers the problem is a mid-conversation system message, sent in the Claude API as `role: "system"` within `messages[]`.